**`ToolChoice` (Claude Messages API)**

`ToolChoice` is the Claude Messages API type that sets how the model should use the tools provided to it. It is a union of four variants: `ToolChoiceAuto`, `ToolChoiceAny`, `ToolChoiceTool` and `ToolChoiceNone`. Together they cover letting the model decide by itself, having it use any available tool, having it use a specific tool, and having it use no tools at all.

```
ToolChoice = ToolChoiceAuto or ToolChoiceAny or ToolChoiceTool or ToolChoiceNone
```